**Default behavior versus your responsibilities when deploying custom Agent Skills**

Custom Agent Skills are folders built around a `SKILL.md` file. Some of their behavior on Claude Platform is fixed, and an enterprise has to supply the surrounding process. The table pairs two platform behaviors with the work they create.

| Platform behavior | Consequence | What the organization does |
| --- | --- | --- |
| A Claude API request with no `version` for a Skill uses the latest version | A new version uploaded by any workspace member alters production agents at once | Pin each production Skill to a specific version |
| A custom Skill stays on the surface where it was uploaded | An API upload is absent from claude.ai and Claude Code, and the reverse also holds | Upload and manage separately on each surface, and build a synchronization process if several are in use |

The second row raises a question: when copies of a Skill sit on three surfaces, which one is authoritative? The answer is the copy in Git. Skill source files should live there as the single source of truth, with each Skill directory, including `SKILL.md` and everything bundled with it, tracked as its own folder. The synchronization process then works from that folder to keep the surfaces consistent.

Record keeping also falls to the organization. An internal registry should describe each Skill, and two of its fields are easy to overlook. The dependencies field names the MCP servers, packages or external services that the Skill needs. The evaluation status field shows when the Skill was last evaluated and what the results were. These sit alongside the purpose, owner and deployed version of the Skill.